When a Zoom integration hits a scope failure or an auth failure during execution, the response is to pause first and then re-authorize, using the correct app type and the correct scopes. This guidance closes the decision tree in the General Skill 5-Minute Preflight Runbook, which accompanies the `general` skill in the partner-built Zoom plugin for Claude in the anthropics/knowledge-work-plugins repository.